**Q: I had a pile of MCP Inspector tabs open, and one of them suddenly popped up "Browser connection limit reached". Nothing errored, it just hangs. Did my server crash?**

That warning is about your browser. All tabs on one origin share six HTTP/1.1 connections per host, and every MCP Inspector web client tab holds one for its event stream to the backend. Once enough tabs use up the pool, the browser queues further requests rather than failing them, which explains a hang with no error.

A tab that detects this opens Active Sessions, the list of sessions the backend holds, and shows the warning. The tab cannot operate properly until you close another Inspector tab. The warning clears once the queued request completes.